**Q: How does a pulse day record show what scrap and downtime cost us, and will our rate be written on it?**

The rate value itself is never stored in `rate_source`. In the claude-for-manufacturing pulse day record, that required enum holds one of `env_variable`, `profile_confirmed`, `profile_placeholder` or `unset`.

Costs go in the required `loss_usd` object, shaped `{scrap, downtime, currency}`. Its `downtime` is null when unpriced, and its `scrap` is null when no standard cost was available. The `unpriced` list names each quantity left without a price and says why. The contract's worked example reads:

```yaml
loss_usd: { scrap: 412.50, downtime: 1187.50, currency: USD }
rate_source: profile_placeholder
unpriced: ["PN-4402-A scrap, unit conflict each / box12"]
```